**Why can't I cache just part of a toolset?**

*I'd like a breakpoint midway through Claude's browser use toolset, after the members I rely on most. Same wish for computer use. Is that possible?*

No, and the reason is how these toolsets load. On the Claude API, the members of the browser use toolset load as one definition, and so do the members of the computer use toolset. `cache_control` therefore isn't accepted inside a member's `configs` entry. Attach it to the toolset entry in your `tools` array:

```json
"cache_control": { "type": "ephemeral" }
```

The breakpoint, which marks the end of the cached prefix, then lands after the toolset's definition. An `mcp_toolset` entry follows the same placement rule, with the API applying the marker to the final expanded tool.